A fixed network allowlist with no unsandboxed retry is something an organization can impose on Claude Code through managed settings. To stop a blocked command from trying again outside the sandbox, set `allowUnsandboxedCommands` to `false`. To hold the network to npm and GitHub and keep users from extending it, list both hosts in `allowedDomains` and turn on `allowManagedDomainsOnly`. All of this lives in the `sandbox` key of `managed-settings.json`, activated by `enabled`:

```json
{
  "sandbox": {
    "enabled": true,
    "allowUnsandboxedCommands": false,
    "network": {
      "allowedDomains": ["registry.npmjs.org", "github.com"],
      "allowManagedDomainsOnly": true
    }
  }
}
```